**Q:** Is strict type checking of responses all-or-nothing in the Anthropic Java SDK, or can I scope it?

**A:** You choose the scope. The `responseValidation(true)` option, which checks upfront that a response is completely well-typed, exists at two levels. For a single call, put it in `RequestOptions` and pass that as the second argument:

```java
import com.anthropic.core.RequestOptions;
import com.anthropic.models.messages.Message;

Message message = client.messages().create(
    params,
    RequestOptions.builder().responseValidation(true).build());
```

To make it the default for every method call, set it when you build the client:

```java
import com.anthropic.client.AnthropicClient;
import com.anthropic.client.okhttp.AnthropicOkHttpClient;

AnthropicClient client = AnthropicOkHttpClient.builder()
    .fromEnv()
    .responseValidation(true)
    .build();
```

With neither setting, a mismatched response throws only when the bad property is accessed directly.